**Moving from Claude Pro to Team**

I've had Claude Pro on my work email for a while, and now a couple of coworkers want in. Do I have to register from scratch to get the Team plan?

No. Anyone with an existing Free, Pro or Max account on a work email can upgrade from it. Sign in to that account, go to claude.ai/upgrade, and follow the steps to create your Team. Watch for a checkbox labeled "Keep your personal account separate". When it appears, the default is an in-place upgrade of your existing organization, and content moved into the organization can't return to a personal account. When it doesn't appear, you get a separate Team plan with a new organization ID.